Instead of "cleared to ship," a non-lawyer using Anthropic's product-legal plugin is told to expect "here's what I found and here are the questions to ask before you ship." Outputs for such users are research meant for an attorney to review rather than verdicts, yet nothing is withheld: launch review, feature risk assessment, marketing-claims review and triage all remain usable. Claude is instructed to explain this a single time, without repeating it on each output, by the `cold-start-interview` skill in anthropics/claude-for-legal.